Every time an airport parking operator adds a language to its help chat, a developer clones the English bot, sends hundreds of canned replies out for translation, and then maintains one more copy. Five clones exist, and travelers still arrive writing in languages that none of them cover.

Scalable multilingual support is one of the reasons Anthropic lists for choosing Claude over other LLMs (large language models) in customer support. Claude can hold conversations in over 200 languages. A separate chatbot for each supported language is not needed, and neither is an extensive translation process for each one.

For the parking operator, the design changes from one bot per language to a single support chatbot built on the Claude API. The developer plans one customer interaction covering bookings, shuttles and gate problems, and Claude carries on that conversation in the traveler's language.